Suppose Claude, using the Claude API's browser use tool, asks to activate or close a tab with an identifier that is empty, exceeds 4,096 characters, or contains a newline, another control character, or a Unicode line or paragraph separator. Your application should reply with an error result (`is_error: true`) rather than the usual `browser_state` tab report. The reason is that the API copies the call's `tab_id` into the text it writes for the result, so the block's length and character limits extend to the inputs of `switch_tab` and `close_tab`.